A payments manager is about to close a mismatch between his ledger and a wallet's on-chain balance when he notices a small amber marker on that row. He wonders what it is warning him about.

The marker comes from the `tres-recon-gaps` skill in the TRES Finance plugin for Claude Code. The skill fetches reconciliation gaps, the differences between ledger and on-chain balances, with the `reconciliation` query, and each row includes a `pendingTransactionsCount` field. When a row has `pendingTransactionsCount > 0`, the skill shows an amber warning badge.

The reason is that pending transactions may reduce the gap once they are confirmed, so the figure the manager sees may shrink. The reduction is possible rather than certain. Each row also returns `pendingTransactionsTotalAmount`, and the dashboard's five summary cards include a pending transaction count.